Copying a token from one Claude Enterprise MCP tunnel to another doesn't work, since every token is valid for one tunnel only. An organization with three tunnels needs separate tokens for each of the three. They come from claude.ai, where a person with the Owner or Primary Owner role creates each token and selects its lifetime. The one-tunnel rule covers both types, the connect token and the setup token.